**How to set up security review in Claude Code**

These steps follow recommendations in Anthropic's guide "Scaling agentic coding across your organization."

**1. Write the policies down.** Put explicit security rules in your CLAUDE.md files, where Claude Code can reference them. The guide calls this policy-as-code enforcement, and its example rules are:

```
All database queries must use parameterized statements
API endpoints require authentication middleware
No hardcoded secrets in configuration files
```

**2. Review before committing.** From your terminal, run the command for an ad-hoc security analysis:

```
/security-review
```

It uses a specialized security-focused prompt that looks for common vulnerability patterns, including:

- SQL injection risks
- cross-site scripting (XSS) vulnerabilities
- authentication and authorization flaws
- insecure data handling
- dependency vulnerabilities

**3. Cover GitHub Actions workflows too.** You can also configure a `/security-review` slash command that audits GitHub Actions workflows for security vulnerabilities. It does so by checking the workflows against the policies defined in your CLAUDE.md files, so the rules written in step 1 are reused here.

**4. Ask for a fix with every finding.** Have Claude Code propose a specific, tested alternative instead of only reporting the problem. For an injectable query, the guide wants "This SQL query is vulnerable to injection—here's the parameterized version" to become part of Claude Code's standard response pattern. A finding such as "This cookie handling is insecure" should arrive together with "Use httpOnly and secure flags with SameSite=Strict configuration."